**Questions and answers: how Subframe keeps screens consistent**

*What is a design system in Subframe?*
Subframe, a UI design plugin for Claude, lets users assemble a design system from two kinds of material. The first is code-ready headless components (Radix, shadcn, Base UI), meaning components that come without fixed styling. The second is design tokens, named style values that Subframe keeps in a theme.

*Do new screens use that system?*
Yes. The design system serves as a single source of truth, so a new screen is designed with the same components and tokens as the screens that came before it.

*What happens to existing screens when a component or token changes?*
Every screen updates when the components or tokens change.

*Does Subframe remember choices made earlier?*
Its marketplace listing says that Subframe learns the user's preferences. The listing also describes design documents, which record the user's decisions so that later screens build on them. Design documents hold decisions, while the design system holds the components and tokens.

*Can these objects be removed?*
The plugin has deletion tools for its design objects. Three of them name the objects discussed above: `delete_theme`, `delete_component` and `delete_design_document`. The other five are `delete_canvas`, `delete_folder`, `delete_page`, `delete_project` and `delete_snippet`.